**`plan` mode and protected-path writes in Claude Code**

`plan` is the Claude Code permission mode for exploring a codebase before changing it. Its rule for writes to protected paths, the locations holding repository state and Claude's own configuration, depends on the session. In an interactive terminal session with bypass permissions available, such a write can be allowed. Otherwise there are two outcomes: the write is routed to the auto mode classifier when that classifier reviews commands during planning, and the user is prompted when it doesn't.